The FullEnrich plugin for Claude has six tools for enrichment and export. On the enrichment side are `enrich_bulk`, `enrich_search_contact` and `get_enrichment_results`. On the export side are `export_contacts`, `export_companies` and `export_enrichment_results`. Enrichment here means adding work emails and phone numbers to selected contacts, and results can be exported as CSV or JSON. Counting its search tools, its list tools and `get_credits`, the plugin's Claude marketplace listing names 13 tools in total.